Sanjay is an on-call engineer. When an alert fires, he needs to know what his team decided about that system's failure modes and whether the alert fits a known one. He has seen the company's lawyers get cited briefs from Claude Cowork and assumed the setup was only for them.

It isn't legal-specific. It can work for any role that fields fast questions about past decisions, including support and escalations, compliance and risk, finance, and engineering on-call. The setup is the same every time:

1. Get a skill that knows where decisions are recorded and how they are read, either from a plugin he tailors or by describing one to Claude.
2. Schedule it so the day is sorted before it starts.
3. Run a brief on the question and verify the source line.
4. Close the loop with a connector so the decision lands where his team can find it.